A marketing coordinator at a regional theater company has a new season to promote on X. He has a trailer for the opening play, a poster, a set of photos from several productions and a few lines of copy. He wonders whether he can build all of it from Claude, and whether anything would go through without his say.

The X Ads by Markifact plugin in the Claude marketplace addresses both questions. According to its listing, Markifact's X Ads (Twitter Ads) MCP builds campaigns, ad groups and ads in four formats: text, image, video and carousel. His copy suits a text ad, the poster an image ad, the trailer a video ad and the photo set a carousel ad.

On his second question, the listing states: "Every change waits for your approval." Each campaign, ad group or ad built through the plugin waits until he approves it.